**Could organization webhooks push me updates on how much our devs use Claude Code?**

That's a different tool's job. Organization webhooks on Claude Platform let you register endpoints that receive events about enforcement actions on your organization's user profiles.

For the question you're asking, use the Claude Code Analytics API. Its purpose is monitoring how widely Claude Code has been adopted and tracking developer productivity. So a report on which share of the work has moved to Claude Code starts from the Claude Code Analytics API, while a handler that reacts when an enforcement action affects a user profile starts from organization webhooks.